Roster entries for stored agents in Claude Managed Agents (beta) take three forms, which differ in the version they select. The roster is a coordinator's `subagents.predefined_agents` list of agents to delegate to. A bare string references the agent's latest version. An agent reference without `version` pins the version that is latest when the coordinator is saved. An agent reference with `version` pins that exact version. In Python:

```python
"predefined_agents": [
    "agent_abc123",                                         # latest version
    {"type": "agent", "id": reviewer.id},                   # latest at coordinator save time
    {"type": "agent", "id": test_writer.id, "version": 4},  # exactly version 4
]
```